PowerPoint (By Anthropic), an extension in the Claude marketplace, uses macOS AppleScript automation to control Microsoft PowerPoint. Access comes with a condition: the extension requires the user's explicit permission before it accesses PowerPoint. That permission is given through macOS security prompts, so the user has to approve access at the operating system level before Claude can work in PowerPoint through the extension.